A data analyst at an online school finds duplicate rows in a table fed by Zoom notifications, and her counts come out too high. The developer confirms that Zoom delivered some events more than once and that the code wrote a row every time.

Zoom can retry webhook delivery, so the same event may arrive again. The Zoom plugin's webhooks troubleshooting guide, part of Anthropic's knowledge-work-plugins repository, says to make handlers idempotent, meaning that receiving an event a second time has no additional effect.

The method it gives is deduplication by event ID or timestamp plus payload identifiers. The developer uses those values to recognize an event that has already been handled and skips it, so a repeat delivery adds no row. The same guide entry also recommends responding fast by acknowledging as soon as possible and then enqueuing the work.